**Projects where Claude Code's launch inference is unreliable**

An app that depends on a database, an env file, a graphical session or a multi-step build goes beyond a standard launch, and Claude Code becomes unreliable at inferring how to start it. That inference draws on whether the project is a CLI, server, TUI or browser-driven app, and on the contents of the README, `package.json` or `Makefile`. It is what lets the bundled skills `/run` and `/verify` operate with no prior setup.